Pre-built Agent Skills come ready-made from Anthropic and address common document tasks. There are four formats in the set: PowerPoint, Excel, Word and PDF. A Skill is a package of instructions and resources that extends Claude, and these pre-built ones can be used on claude.ai, through the Claude API, and on some cloud platforms, which means not every cloud platform offers them.